**`model.inference_geo` across a coordinator and its roster**

`model.inference_geo` pins an agent's inference geography in Claude Managed Agents (beta). In a multiagent setup the pin must be uniform: the coordinator and every member of its roster, the agents that it delegates to, either share one value or all leave it unset. A mismatched roster produces a 400 validation error. The rule is checked when the agent is saved, and again when a `model` override at session creation changes any of the pins.